An account director for a large customer hears that a dashboard is being redesigned. She worries that the change may break something her company promised that customer in a negotiated agreement.

Her concern falls under contractual commitments, the first category of the Eight-Category Launch Review Framework in Anthropic's `product-legal` plugin (anthropics/claude-for-legal). Its key question is: "Does this conflict with any customer-facing promise?"

The check covers five places where promises are made: the Terms of Service, service-level agreement (SLA) commitments, marketing materials, customer contracts and published documentation. Among contracts, the framework singles out enterprise master service agreements (MSAs) with custom terms, which is the kind of document she has in mind.

The category is auto-skipped only when there are no customer-facing changes: an internal tool, infra, or a change invisible to users. A redesigned dashboard that customers see does not meet that condition.